Starting Claude's reply for it, known as prefill, is rejected by Claude Opus 5.6, so Messages API code from Claude Opus 4.5 or 4.1 drops those assistant turns. That code also swaps `output_format` for `output_config.format` (Ruby: `output_config.format_`; Java, PHP: `outputConfig.format`; C#, Go: `OutputConfig.Format`). From Claude Opus 4.1 only, upgrade any earlier text editor tool version and handle one more stop reason, shown here in Python:

```python
response = client.messages.create(...)

if response.stop_reason == "model_context_window_exceeded":
    # Handle this stop reason
    pass
```